Over several months, Hana has kept adding tools to the warehouse assistant her logistics team uses: one for pallets, one for carriers, dozens more with long definitions. One morning a request is rejected outright, and she wants to know whether her tool collection is to blame.

If the Claude Messages API answers with HTTP status 400 and `error_code: "available_tools_limit_exceeded"`, it is. This error means that the tools available after a message exceed a limit on their number or on their size. Either one can trigger it, so Hana should look at both how many tools are available and how large they are. The error's `details` is an `AvailableToolsLimitExceededErrorDetails` object, whose one field is the same code:

```json
{"error_code": "available_tools_limit_exceeded"}
```